**`diagnostics` (beta Messages API body parameter)**

`diagnostics` is an optional body parameter of the beta Claude Messages API (`POST /v1/messages`) that provides request-level diagnostics. Supplying `previous_message_id` in it identifies a prior request to compare against. The response then includes `diagnostics.cache_miss_reason`, which explains any prompt-cache divergence from that prior request. The parameter may also be `null` or left out.

```json
{
  "diagnostics": {
    "previous_message_id": "<previous message id>"
  }
}
```